**Q: Where can the PDFs come from when I use `/pdf-viewer:open`? Can I paste the address of the web page where a report is offered for download?**

Paste the link to the PDF itself instead. The `/pdf-viewer:open` command in the PDF Viewer plugin, from Anthropic's anthropics/knowledge-work-plugins repository, lists three supported kinds of source:

- **Local files**, given as paths or dragged and dropped into your working directory.
- **arXiv links.**
- **Any direct HTTPS PDF URL.**

The third kind carries the condition that matters for your report: the command says to "use the PDF link, not a landing page". Find the HTTPS address of the PDF file on that download page and pass it to the command as its `[path-or-url]` argument.